Turning on the Claude Code sandbox doesn't hide a home directory's credentials from the shell commands Claude runs. Paths covered by `Read` deny rules are off limits by default, but most of the remaining machine is readable, `~/.ssh` and `~/.aws/credentials` among it. Blocking a file read takes an entry like `"files": [{ "path": "~/.ssh", "mode": "deny" }]`, and removing a secret from those commands' environment takes one like `"envVars": [{ "name": "GITHUB_TOKEN", "mode": "deny" }]`. Both lists go in the `sandbox.credentials` block.